**Why earlier tool results are gone by ticket 5**

By the fifth ticket of a support queue, the agent in the Claude Cookbook demo of November 24, 2025 no longer had the full tool results of tickets 1-4 in its context. Detailed classifications, knowledge base searches and drafted replies had been dropped, and a summary was all that remained of them. Dropping that detail is how SDK-based automatic context compaction works: after each event the task proceeds from the summary alone. The Anthropic Python SDK exposes it as `compaction_control`, which fits older models or cheaper summarizers, whereas Opus 4.6 users were directed to server-side compaction.